**Q: Where do I get analytics and recordings for Zoom Phone call queues?**

They come from two GET endpoints with different path shapes:

```
GET /phone/call_queue_analytics
GET /phone/call_queues/{callQueueId}/recordings
```

The first lists call queue analytics, and its operation ID is `callqueueanalytics`, written entirely in lowercase. Its path has no queue ID and uses the singular `call_queue`. The second, `getCallQueueRecordings`, gets the recordings of the queue identified by `callQueueId`. Both are Zoom Phone API operations under the Call Queues tag, as listed in the Phone API reference of the Zoom plugin, a partner-built Claude plugin in Anthropic's knowledge-work-plugins repository.